**Code review: fetching a file with the Claude Files API**

A pull request adds a shell step meant to save a stored file to disk:

```bash
curl "$BASE_URL/v1/files/$FILE_ID" \
  -H "x-api-key: $API_KEY" \
  -H "anthropic-version: 2026-10-21" \
  -H "anthropic-beta: managed-agents-2026-04-01" \
  -o report.out
```

`BASE_URL` is the Claude API address and `FILE_ID` identifies the file.

**Comment 1: wrong endpoint.** `GET /v1/files/{file_id}` is GetFile, and it answers with the file's metadata. The saved output would describe the file instead of containing it. The SDK name for this call, `retrieve_metadata`, makes the purpose clear. File content comes from DownloadFile, which appends `/content` to the path.

**Comment 2: unneeded header.** `managed-agents-2026-04-01` belongs to Managed Agents endpoints such as agents and sessions. The Files API is out of beta, as is the Skills API, so neither needs `anthropic-beta`.

The revised step:

```bash
curl "$BASE_URL/v1/files/$FILE_ID/content" \
  -H "x-api-key: $API_KEY" \
  -H "anthropic-version: 2026-10-21" \
  -o report.out
```

**Comment 3: the rest of the lifecycle.** The description mentions a later cleanup job. Three more operations complete the Files API. ListFiles (`GET /v1/files`) enumerates files, DeleteFile (`DELETE /v1/files/{file_id}`) removes one, and UploadFile (`POST /v1/files`) adds one. GetFile and DeleteFile share a path and differ only in HTTP method, so the cleanup script must send `DELETE` explicitly.